**Forgot whether I added my MCP server just for this repo or everywhere. Quick way to check?**

Run `claude mcp get` with the server's name. For a Model Context Protocol (MCP) server named `claude-code-docs`:

```bash
claude mcp get claude-code-docs
```

Claude Code shows which scope contains the server's definition. If it is `local`, the server is private to you and active only in this project. With `user`, it is private to you but active in all your projects. A `project` result means the definition is in `.mcp.json` in the project root and is available to everyone who clones the repository. The name to pass is the one you chose when you ran `claude mcp add`.